`ZoomVideoSDKRawDataPipeDelegate` is the delegate that the Zoom plugin's Raw Recording guide uses to receive raw video on Android. It is passed to `setDelegate` on a `ZoomVideoSDKVideoCanvas`, and its `onRawDataFrameReceived` method gets YUV frames as `ZoomVideoSDKVideoRawData`:

```kotlin
val canvas = ZoomVideoSDKVideoCanvas(context)
canvas.setDelegate(object : ZoomVideoSDKRawDataPipeDelegate {
    override fun onRawDataFrameReceived(rawData: ZoomVideoSDKVideoRawData) {
        // Process YUV frame
        // Note: Performance-intensive on mobile
    }
})
```

Android has the same battery and performance concerns as iOS, according to the guide, which suggests considering cloud recording instead for mobile apps.